To attach a conversation ID to the OpenTelemetry tracing of one Claude API request in PHP, use the request options of that request. With the Anthropic PHP SDK, pass `requestOptions` to the method, give it an `openTelemetry` array, and place the ID string under the key `conversationId`.

```php
use Anthropic\Client;

$client = new Client();
$message = $client->messages->create(
    maxTokens: 1024,
    messages: [['role' => 'user', 'content' => 'Hello, Claude']],
    model: 'claude-opus-5-6',
    requestOptions: ['openTelemetry' => ['conversationId' => 'conv_42']],
);
```